# Troubleshooting: visibility and control in Claude Managed Agents

These entries cover three gaps in applications built on Claude Managed Agents, Anthropic's suite of APIs for hosted agents. A session is one individual agent run started from your application.

## Users cannot see what the agent is doing

Surface the event stream in your interface. Claude Managed Agents sends every tool call of a session back to your application in real time through the event stream. A Kanban board, for example, can show the calls while Claude compresses images or defers scripts.

## The result misses some of your requirements

Define an outcome. Outcomes are rubrics and graders that state what done looks like and check for it. For a website optimization task, a rubric could require a Lighthouse score above 90, no render-blocking resources, and lazy loading for all images.

With a rubric in place, the evaluation is done by a separate grader that runs in its own context window and compares the output with your criteria. Claude then reads the feedback, goes back in, repairs what it missed and resubmits, and it iterates until the criteria are met. A resubmission after grader feedback is therefore the expected behavior.

## You need to review an action before it happens

Use a permissions policy, which makes sensitive actions wait for a human. Take an agent that posts incident summaries to Slack. The policy fires before the post, a person sees the draft on screen and approves it, and then the message is sent.